**"Tell Claude what it can't see" in Claude Code**

"Tell Claude what it can't see" is the Claude Code practice of supplying information that reading the repo won't provide. It is the remedy for two symptoms. In the first, Claude builds something different from what the user had in mind. In the second, Claude has to rediscover the same fact at the start of every session. Both point to missing information, such as a deploy process known only to one person.